**Q: Global endpoint only. Can my EFS bucket go in whatever location I prefer?**

No, the location is fixed: a bucket for the Global endpoint goes in `us-east4`. For Enterprise Frontier Safeguards (EFS, in beta) on Claude models on Google Cloud (Google managed), a "region" means a group of endpoints, and each region you use needs its own bucket in a set location:

| Region | Endpoints | Bucket location |
| --- | --- | --- |
| `us` | US multi-region | `us-west3` |
| `eu` | EU multi-region | `europe-west4` |
| `global` | Global | `us-east4` |

Adding the EU multi-region later would therefore mean a second bucket, in `europe-west4`. Ask your Anthropic account team first if you want to use a regional endpoint. Batch prediction isn't covered by EFS.